Cloud Audit Logs leaves out some changes made on the Claude Console's Data retention page for Claude Models on Google Cloud (Anthropic managed). The unrecorded changes are those to storage destinations, to the policy for new workspaces, and to a workspace's storage, key, or Anthropic Human Review setting. The Data retention page is where you add the bucket and key for Enterprise Frontier Safeguards, a beta feature.